**Q: So if I say "looks good," the proposal-builder skill shouldn't treat that as permission to send. Correct?**

Correct. In Anthropic's Small Business plugin, the proposal-builder gotchas file lists routing a proposal to DocuSign because the owner said it looked good as a mistake. Before sending, Claude is told to state what will happen: the recipient, the total, the routing and what fires on acceptance. It then waits for a yes on that specific action. The file's reason is that a priced proposal commits money, calendar and reputation, and it cannot be recalled once the customer has read it.